**Staying on an older model behind a Claude apps gateway**

The model defaults for the Claude apps gateway were updated on December 17, 2026, in Claude Code 2.1.352. From that version, running `/model` behind a gateway listed which Opus, Sonnet and Haiku versions the gateway provides. Anyone who prefers to remain on an earlier Opus sets `ANTHROPIC_DEFAULT_OPUS_MODEL`, and the equivalent for an earlier Sonnet is `ANTHROPIC_DEFAULT_SONNET_MODEL`.